# Design note: showing Claude a meal plan instead of describing one

**Context.** Our prompt asks Claude to write a meal plan for an athlete. The output is a detailed report, and it has to respect the athlete's goals and restrictions while giving food choices and quantities.

**Options considered.** The first option is to describe the report in instructions, covering each nuance of layout and detail. The second is to place an example in the prompt: a sample input with the ideal output for it.

**Decision.** We add an example. Structured output, whether a JSON object or a detailed report like ours, is where examples are especially valuable, because the prompt can display precisely what a good result looks like. A description alone only talks about the format.

**Rationale.** An example shows rather than tells. Parts of what we want from a meal plan are hard to explain in words, and a finished plan demonstrates them directly. That makes the prompt more reliable and helps Claude understand a complex requirement without our spelling out every nuance.

**Where the example comes from.** Our prompt evaluation already produces candidates. Its HTML report has one row per test case, giving the case, its criteria, Claude's output and a score. We take the input/output pair from a row that scored 10 and copy it into the prompt. In a run where no row earns a 10, we use the highest score available. Given a row scored 10 and a row scored 8, the first is the one to copy, since the purpose is to let Claude see what "perfect" looks like for this particular task.